A data analyst on a freshly issued laptop worries about two things before connecting her team's private server to Claude: that some tool is missing, and that she will get the certificate details wrong, since she has rarely made one.

The `/create-docker-mcp-tunnel` command in Anthropic's mcp-tunnels plugin addresses both. Its first step, called preflight, checks for Docker, Docker Compose and OpenSSL, and tests outbound connectivity. Those match what the plugin requires, including OpenSSL 1.1.1 or newer and outbound access to Anthropic.

Its third step, certificates, uses OpenSSL to generate a certificate authority (CA) and a server certificate. It writes them with the exact extensions that the MCP tunnel requires, so she does not have to work out those settings herself. She then uploads the resulting `ca.crt` in the Claude Console to register the CA.